**Q: Why did cost per solved task drop so sharply across Claude Opus versions on Terminal-Bench 3?**

The pass rate rose steeply. Anthropic's results at `high` effort were:

| Model | Tasks solved | Cost per solved task |
| --- | --- | --- |
| Claude Opus 4.7 | 7% | $183 USD |
| Claude Opus 4.8 | 15% | $63 USD |
| Claude Opus 5 | 41% | $28 USD |

Failed attempts still bill their tokens, so where older models mostly fail, the pass rate decides how much an upgrade saves. Here the step from Opus 4.8 to Opus 5 saved 56% per solved task.

The opposite case applies where older models already solve most tasks: the cost of each attempt decides the saving. On the SWE-bench Pro subset, Claude Opus 5.5 scores about the same as Claude Opus 5 for 78% less.